The lead-finder skill in Anthropic's Small Business plugin, kept in the anthropics/knowledge-work-plugins GitHub repository, scores each sales prospect from three components:

```
score = (fit x 0.4) + (signal x 0.4) + (reachability x 0.2)
```

Fit is how well the company matches the owner's customer profile, signal is evidence that something is happening there now, and reachability is how directly the owner can get to the decision-maker. Each component runs 0 to 10. The resulting score decides the order in which the business owner works the list, which the skill regards as the main thing the list is for.